**Can I get pinged when my remote Claude session needs me, even with my laptop shut?**

*I start long jobs from Claude Desktop over SSH, close the lid, and come back hours later to find Claude stuck on a permission prompt. Is there any way to be told?*

Yes, with hooks. In a Claude Desktop SSH remote session, the Claude Code engine runs on the remote host, and hooks are commands that the engine runs there. You can use them to alert yourself in three situations: a turn is waiting at a permission prompt, a turn has finished, or a turn has failed with an API error. The hooks also run while Claude Desktop is disconnected, so a closed lid doesn't stop them. One gap remains: the permission alert doesn't run for a tool call that is waiting for Claude Desktop's own check.